**Filling a Claude Code mod's pane with content**

After a mod opens a pane with `$.ui.open({ id: 'gallery', focus: true, closeOnEscape: true })`, something has to supply what the pane shows. That takes three steps in JavaScript: hand on any pane whose `e.requestId` isn't `gallery`, obtain the elements, and return the element to draw.

```javascript
if (e.requestId !== 'gallery') return next(e)
const { Box, Text, Button, Input, Select, Link, Markdown, Code, Raster, Svg } = $.ui.resolve(e)
return Text({ children: ['Plain text'] })
```

Those lines form the body of an `async ($, e, next)` handler, attached with `on` to the `ui.render` event under the filter `{ component: 'Pane' }`.